**The earlier layout of the Claude Desktop Code tab**

The earlier layout is a version of the **Code** tab in Claude Desktop in which a new session displays the environment, the choice of where Claude runs, above the prompt box rather than under it. In this layout you pick the environment and any project folder or repository above the prompt box. The permission mode and the model are in the row beneath it. The earlier layout has no session details panel, and it has no saved local and SSH environments.